The `aso-audit` skill belongs to the AppFollow AI Toolkit plugin in the Claude marketplace. It performs an ASO (app store optimization) audit of a single app on the App Store or Google Play, market by market, and the audit is read-only. Eight scored checks make up the audit. Among them are listing fill, top terms in the text, terms close to page one, and keyword gaps against search rivals.